**My cleanup script fires `user.interrupt` at a Claude Managed Agents session, posts a short "shutting down now" message, and deletes it right away. Is that order fine?**

Two parts need to change. When you stop a running Claude Managed Agents session on Claude Models on Google Cloud (Anthropic managed), don't send a `user.message` event after the `user.interrupt` event, so drop the "shutting down now" message. The script should also wait before it removes anything. The sequence is:

1. Send the session a `user.interrupt` event, with no `user.message` event after it.
2. Wait until the session's status is `idle`.
3. Archive or delete the session if you no longer need it.

The third step is conditional, so skip it for a session that you still need.